Fetching an organization's IP allowlist and then replacing it takes just one scope on an Enterprise Admin API key. Normally a write or delete scope has to be paired with a read scope before the key can call read endpoints, but the allowlist's write scope already includes reading. This single exception is `write:ip_allowlist`, which applies to Admin API endpoints that are in beta.